**What setup consists of before any Claude Managed Agents session runs**

Three pieces make up the setup of a Claude Managed Agents integration. First come the definitions, kept in version control: a Markdown file for the agent and a YAML file for its environment, the sandbox config. Next is a sync of those files with the `ant` CLI (upgrade it if it is older than 2.18.0):

```sh
ant apply agents/<name>.md environments/<name>.yaml
```

Last is the file that receives the resulting IDs. It belongs beside the definitions, since the next sync creates duplicates without it, and its name is `claude-lock.json`.